Noor works in the terminal with the Claude Code CLI on a language-learning app. She wants Claude to tap through her iOS build, and some days she also wants it to click around another Mac program.

Both needs involve computer use, which is screen control by Claude, but its role differs by surface:

- **Claude Code CLI:** computer use is how Claude reaches the iOS Simulator.
- **Claude Code Desktop:** computer use provides screen control for apps that have no dedicated pane.

The iOS Simulator does have a dedicated pane in Claude Code Desktop on macOS, the iOS Simulator pane (public beta). There Claude controls the simulator directly, so computer use isn't needed and Noor can keep using her screen. For the other Mac program, which has no pane, computer use in Desktop is the fit.